Cache invalidation in Claude prompt caching flows down the order `tools` → `system` → `messages`: a change at one level invalidates that level and every later one. Modifying a tool's name, description or parameters hits the first level, so the entire cache is invalidated. Changing the `tool_choice` parameter affects message blocks only. Adding or removing an image anywhere in the prompt likewise invalidates only message blocks, and in both of those cases the tools and system caches stay valid.